**"Not available" in Managed Agents: does my Haiku 4.5 agent skip reasoning?**

*I saw that extended thinking isn't offered in Claude Managed Agents, so I assume an agent on Claude Haiku 4.5 just answers with no thinking step at all.*

That assumption is wrong. What's unavailable is your ability to configure extended thinking, meaning you can't supply a `budget_tokens` value. On Claude 4.5 models, Managed Agents turns on manual (budget-based) thinking by itself, so the agent does think.

The limit is that the budget is fixed. You can neither increase it for hard jobs nor reduce it for easy ones. The control Managed Agents points you to is effort, set on the agent's model. If choosing the exact token budget for Claude Haiku 4.5 matters, call the Messages API, where extended thinking is available for that model.